Marta runs a small furniture shop and wants her ads to appear on streaming television. She would like to buy the airtime herself, and she already does much of her work in Claude, so she wonders whether a tool exists that fits both wishes.

Vibe.co is a self-serve streaming TV advertising platform with 500+ premium channels, and it has a listing on the Claude marketplace at claude.com/marketplace/plugins/vibe-co. The listing's tagline reads: "Plan, launch and measure TV ads wherever you use Claude." Because the platform is self-serve, Marta runs the campaigns on her own account. Because it connects to Claude, she can handle the planning, launching and measuring there. The listing carries an "Add to Claude" link, which opens in a new tab.